**How far does one `ANTHROPIC_ENVIRONMENT_KEY` reach? Trying to size the damage if untrusted code grabs it in my self-hosted Claude Managed Agents setup.**

That key, the environment service key, is scoped to a single environment's work queue. If all your sessions share one environment, the key reaches all of them.

When your self-hosted sandboxes in Managed Agents (beta) run untrusted code, consider provisioning a separate workspace and environment for each trust boundary. With one boundary per user, for instance, each key reaches only that user's sessions.

Cloud platforms work differently, because the worker authenticates with the platform's credentials there. On Claude Models on Google Cloud (Anthropic managed), the worker's IAM role covers every workspace in the project, so separation requires a separate project for each untrusted workload.